# Briefing: Safeguards in the Cloudflare Worker Sandbox Demo

**Subject.** The Cloudflare Worker variant of the self-hosted sandbox demos in anthropics/claude-quickstarts, which runs each managed-agent session's tools in a Durable Object instead of a container.

**The environment key.** This credential, used with the self-hosted environment's work queue, stays in the Worker and the Durable Object. Both are code that the developer wrote. According to the README, the agent has no way to read the key, since its bash tool is a stub and its filesystem is a `Map`. The README's account of where the key lives adds that no org API key is involved.

**Incoming requests.** The Worker in `src/index.ts` is POST only, with a 1 MiB cap on the body and a signature check before any polling. It then polls and acks until the queue is empty, stopping at 25 items at most.

**Work items.** An item is skipped when its environment is wrong or its ID has the wrong shape.

**Model-written patterns.** The file `src/tools.ts` defines six tools with `betaZodTool`, in the shape that `client.beta.messages.toolRunner` also accepts. Of these, `glob` and `grep` turn text from the model into a `RegExp`. Pattern length and match count are capped for that reason.

**Duplicate deliveries.** Webhook deliveries are deduplicated by event ID, with "handled" and "in flight" tracked apart. The record lives in one isolate's memory, and Cloudflare may send a retry to a different isolate, which makes this a best-effort measure. The README says that nothing depends on it, for two reasons: claiming a work item is atomic on the server, and the runner for a session is get-or-create.